**Saved trajectories as the top debugging habit**

Saving full per-case trajectories is the single highest-leverage habit for a debuggable Claude API eval. A trajectory holds the messages, tool calls and results, errors, and grader inputs and outputs for one trial of one case. With it on disk, a surprising score can be traced to a fact about the model or to a bug in the eval without re-running anything.